**Get and Update Plugin Marketplace (beta Claude API)**

One path in the beta Claude API carries two operations on plugin marketplaces, the places where Plugins live:

```
GET  /v1/organizations/plugin_marketplaces/{marketplace_id}
POST /v1/organizations/plugin_marketplaces/{marketplace_id}
```

The `GET` form, Get Plugin Marketplace, retrieves a marketplace by its ID. The `POST` form, Update Plugin Marketplace, sets the default installation setting of one of the organization's own marketplaces. An installation setting says which members a Plugin is for. Each Plugin in that marketplace that lacks a setting of its own takes the default as its organization-wide setting, and this covers Plugins added later.